**Q: The claude-automation-recommender skill in the claude-code-setup plugin has a reference list of skills. I assume that list is everything it can suggest, so a project on a less common framework gets nothing tailored?**

That assumption is mistaken. The skills reference file for claude-automation-recommender, in Anthropic's anthropics/claude-plugins-official repository, presents the skills it lists as common patterns only. Its note reads: "These are common patterns. Use web search to find skill ideas specific to the codebase's tools and frameworks."

The list of official plugin skills and custom examples is therefore a starting set. When a codebase uses tools or frameworks that the list doesn't cover, the file's instruction to Claude is to search the web for skill ideas that fit them.